Sometimes a Model Context Protocol (MCP) client gets a 401 Unauthorized response with no WWW-Authenticate header, or with a header that lacks `resource_metadata`, and it still needs to find the server's protected resource metadata. SEP-985 (created 2025-07-16) answered this case by adding a fallback: the client probes the .well-known metadata path, `/.well-known/oauth-protected-resource`. Since that proposal is preserved as a historical record, the present MCP specification is where the authoritative rule is found.